Users of a genealogy research chat sometimes get a blank bubble after a very long exchange, since the front end renders whatever comes back as the answer. The backend uses threshold compaction, the Claude Messages API beta (header `compact-2026-01-12`) that summarizes older context, with `pause_after_compaction` set to `true` on the `compact_20260112` edit.

The blank turn is the pause. When compaction triggers under that setting, the returned message holds only the `compaction` block, which carries the summary, and its stop reason is `compaction`. No reply to the user has been written yet; it comes from the follow-up request that the backend sends after appending the block.

There is one exception to that stop reason. If safeguards block the summary, the stop reason is `refusal` instead, and the original messages need to be kept. The chat should treat both cases as a pause and not display them as an answer.